# Starting from the model: where mid-conversation system messages work

A developer who has already picked a Claude model needs to know which clouds accept a mid-conversation system message for it. Such a message has `role` `"system"`, sits inside the `messages` array of the Messages API, and adds an operator instruction without changing the cached prefix before it.

| Model | Google Cloud (Google managed) and Foundry (hosted on Anthropic) | Amazon Bedrock (bedrock-runtime), InvokeModel only | Claude Platform on AWS | Foundry (hosted on Azure) |
| --- | --- | --- | --- | --- |
| Claude Fable 5.2, 5.1, 5 | Yes | Yes | Yes | No |
| Claude Mythos 5.2, 5.1 | Yes | Yes | No | No |
| Claude Mythos 5 | Yes | No | No | No |
| Claude Opus 5.6 | Yes | Yes | Yes | No |
| Claude Opus 5.5, 5, 4.8 | Yes | Yes | Yes | Yes |
| Claude Sonnet 5.6, 5.5 | Yes | Yes | Yes | Yes |
| Claude Haiku 5.5 | Yes | Yes | Yes | Yes |

The widest coverage among these columns, thirteen models, belongs to Claude Models on Google Cloud (Google managed) and Microsoft Foundry (hosted on Anthropic). On bedrock-runtime the count drops to twelve because Claude Mythos 5 is missing, and the Converse operation does not offer the feature for any model. Claude Platform on AWS omits the whole Mythos family, which leaves ten.

"Microsoft Foundry" alone does not settle the question, since the hosting option decides it. The Fable models, the Mythos models and Claude Opus 5.6 have the feature when Foundry is hosted on Anthropic and lack it when Foundry is hosted on Azure.